**Q: If my app leaves the session while shares are still on screen, how does the Zoom plugin's Windows sample clean them up?**

Its `onSessionLeave()` override calls a method named `CleanupAllShares()`. In the `ScreenShareManager` example for the Zoom Video SDK, from the partner-built Zoom plugin in Anthropic's knowledge-work-plugins repository, that method walks the tracked list, unsubscribes every subscribed share canvas with `unSubscribeWithView`, and then clears the list:

```cpp
void CleanupAllShares() {
    for (auto& sub : activeSubscriptions_) {
        if (sub.isSubscribed && sub.action) {
            IZoomVideoSDKCanvas* canvas = sub.action->getShareCanvas();
            if (canvas) {
                canvas->unSubscribeWithView(mainShareWindow_);
            }
        }
    }
    activeSubscriptions_.clear();
}

void onSessionLeave() override { CleanupAllShares(); }
```

`activeSubscriptions_` is the vector of tracked shares, and `mainShareWindow_` is the window that displays them.